Responses as long as 128k tokens are a native capability of Claude 4+ models, so a C# application can ask for them without any beta opt-in. Neither an `output-128k-*` beta header nor the beta types behind `client.Beta.Messages` are required. With the Anthropic C# SDK, two things are enough: send the request through the streaming path of `client.Messages`, and raise the output limit in `MessageCreateParams` with the `MaxTokens` property.

```csharp
MaxTokens = 128000,
```